**Q: I spotted a Stack Overflow plugin in the Claude marketplace. What is it actually for?**

According to its listing in the Claude marketplace, the Stack Overflow plugin "Enables AI tools and agents to access trusted developer knowledge from Stack Overflow." The listing's tagline puts it more briefly: "Access Stack Overflow's trusted content." So the purpose it states is to give an AI tool or an agent a way to reach Stack Overflow's developer knowledge. The word "trusted" is the listing's own description of that content. The listing shows an "Add to Claude" link for adding the plugin, and it names the three tools that the plugin provides: `so_search`, `get_content` and `answers`.